In the ai-governance-legal plugin, the cold-start-interview skill separates two states of an MCP connector. A connector listed in `.mcp.json` is available; one that is actually responding is connected. The skill instructs Claude to report each connector with one of three marks:

- ✓ only after a successful test, such as a simple MCP list or search call.
- ⚪ "configured but not verified", with a one-line how-to, when there is no way to probe it.
- ✗ "not found", with the manual fallback and how to connect.

Configuration alone never earns a ✓.